**My team uses the Claude API through a client SDK, and a few of us also use the Claude apps and Claude Code. Is there one page that tracks updates to all of it?**

No, you need three places. The Claude Platform release notes cover the Claude API, the client SDKs and the Claude Console, with the newest changes at the top, so your API and SDK updates are there. Release notes for Claude Apps are kept separately in the Claude Help Center. Claude Code updates are recorded on GitHub, in the changelog of the `anthropics/claude-code` repository.